Last month's wording of a greeting script is what a hotel-concierge developer needs back. Her Claude Managed Agents agent has revised the note several times, and fetching it again and again shows only the latest text, so she assumes the older text is gone.

It is still there. The note is a memory, one text file in a memory store (public beta, header `agent-memory-2026-07-22`). Every mutation adds an immutable version, and versions accumulate for the lifetime of the parent memory. `memories.retrieve` always returns the current head, though. History comes only from the version endpoints under `client.beta.memory_stores.memory_versions`. In Python:

```python
# current head only
mem = client.beta.memory_stores.memories.retrieve(memory_id, memory_store_id=store.id)

# history
for v in client.beta.memory_stores.memory_versions.list(store.id, memory_id=mem.id):
    print(f"{v.id}: {v.operation}")
```